**I interrupted a session that had workflow runs going, expecting everything to halt. My code has been waiting for `session.status_idle` ever since. What am I missing?**

The interrupt doesn't end workflow runs. In Claude Managed Agents (beta), sending `user.interrupt` terminates none of the runs that are open at the time.

That explains the wait. Ordinarily, an interrupted turn finishes with a `session.status_idle` event. A workflow run that is still running can keep the whole session in the `running` state, though, and then that idle event might not come. Code that interrupts sessions with open runs shouldn't depend on receiving it.